A hospital kitchen's scheduling tool, written by a contractor named Idris, asks an agent for a staffing proposal. His script saves whatever text comes back, so managers sometimes receive a one-line remark labeled as a plan.

The Claude Cookbook chief of staff notebook (September 2025) handles this for plan mode in the Claude Agent SDK for Python, where the agent plans without acting. Its helpers `extract_plan_from_messages`, `extract_plan_from_write_tool` and `extract_plan_from_claude_dir` share one order of checks. They look inside `<plan>` XML tags first, accepting tagged content longer than 200 characters by default. Without a tagged plan, raw content counts only when it exceeds `min_fallback_length`, which defaults to 500 characters. Anything else yields `(None, None)`.

```python
import re

def extract_plan_from_xml(text, min_length=200):
    if not text:
        return None
    match = re.search(r"<plan>(.*?)</plan>", text, re.DOTALL)
    if match:
        extracted = match.group(1).strip()
        if len(extracted) > min_length:
            return extracted
    return None

def extract_plan_from_messages(plan_content, min_fallback_length=500):
    combined_text = "\n\n".join(plan_content)
    plan = extract_plan_from_xml(combined_text)
    if plan:
        return plan, "message stream"
    if len(combined_text.strip()) > min_fallback_length:
        return combined_text.strip(), "full message content (fallback)"
    return None, None
```